**Is my Bedrock client safe on `anthropic` 1.x?**

*Our Python service creates `AnthropicBedrock()` with no arguments and has worked for ages on `anthropic` 0.x. The `anthropic[bedrock]` extra is unchanged in 1.x, so I can skip it, yes?*

The extra is unchanged, but the client construction still needs review. Bedrock clients written for 0.x of the `anthropic` Python SDK may be relying on the old region fallback, and that reliance is what to check when upgrading to 1.x.

Find both the synchronous and asynchronous constructors:

```bash
rg -n -F "AnthropicBedrock("
```

That literal also matches `AsyncAnthropicBedrock(`. For each client, work out where its region comes from and whether it depends on the 0.x fallback. Include clients built in tests, README snippets and notebooks.